**Pairing session: a coding agent, its thinking blocks and the cut point**

**Ines:** Our agent's history is getting long. I want to use keep-tail compaction on the Claude Messages API: summarize the old messages, then resend the recent ones word for word. Why do the requests need `compact-2026-09-04`?

**Tomas:** That's the beta header. Beta headers unlock experimental features and new model capabilities that aren't part of the standard Claude API yet, and this feature is still a beta for select models.

**Ines:** Is there a parameter for how many turns to keep?

**Tomas:** No, we choose the cut ourselves. Do we send thinking blocks back?

**Ines:** Yes, and our model has preserved thinking.

**Tomas:** Then be careful. In that setup, the thinking inside the kept turns is valid only as long as the conditions for kept thinking are met. One condition is about where the cut lands.

**Ines:** Which positions pass?

**Tomas:** The simple one is right after an assistant reply, so the kept part opens with the next `user` message.

**Ines:** Our agent can work for a long time between user questions. Is there another choice?

**Tomas:** Use the boundary of a request we've already sent. Take that request's `messages` array and compact exactly that, with nothing added or dropped. Whatever the history has picked up since then becomes the kept tail.

**Ines:** So I should store the message list for each request.

**Tomas:** That makes it easy. Also leave no tool call open: a call and its result belong on the same side of the cut.

**Ines:** And a good cut guarantees valid thinking?

**Tomas:** It satisfies the position condition only. The other conditions apply as well.